A lab technician's network share goes offline, and suddenly her sandboxed analysis on Linux cannot read local folders near the share's location, including one she had specifically re-allowed. The share was on her list of places to hide.

When a `denyRead` entry cannot be inspected, because a parent was made unsearchable or a network mount is dead, Anthropic Sandbox Runtime (srt) hides the deepest directory above it that can be inspected. This stand-in hides more than she wrote: nothing beneath it is readable, including `allowRead` carve-outs named there, and a carve-out elsewhere that resolves beneath it is not restored either. The stand-in is never `/`. When `/` is the only directory left, the entry mounts nothing and that deny is not enforced; with `SRT_DEBUG` on, the wrap logs which entry and why.